**`x-mcp-header` schema extension**

`x-mcp-header` is an extension property in Model Context Protocol (MCP) revision 2026-07-28. A server MAY add it to a parameter's schema inside a tool's `inputSchema` (the schema that describes the tool's arguments) to designate that parameter for mirroring into an HTTP header on the Streamable HTTP transport. Its value supplies the name portion of the header `Mcp-Param-{name}`, not the whole header name.

```json
"region": {
  "type": "string",
  "description": "The region to execute the query in",
  "x-mcp-header": "Region"
}
```

With this annotation, the value of `region` is sent in a header called `Mcp-Param-Region`.